Output that a Claude Managed Agents agent saves during a session can be fetched over plain HTTP, with no SDK. The directory that matters is `/mnt/session/outputs/`: what the agent writes there can be listed first and downloaded afterwards. Both steps go through the `/v1/files` endpoints. Managed Agents is in beta, so this cURL listing for the session in `$SESSION_ID` includes `anthropic-beta: managed-agents-2026-04-01`, and it names the session with `scope_id`:

```bash
curl "https://api.anthropic.com/v1/files?scope_id=$SESSION_ID" \
  -H "x-api-key: $ANTHROPIC_API_KEY" \
  -H "anthropic-version: 2026-10-21" \
  -H "anthropic-beta: managed-agents-2026-04-01"
```